`memory` is the component of the Verity by Codacy plugin that browses, queries and extends the project knowledge graph. The graph is located at `.verity/memory/` and is made of typed nodes and edges. Those nodes and edges cover decisions, patterns, security constraints and gotchas. Verity by Codacy is listed in the Claude marketplace as a pair programmer for coding agents.